**Briefing: the TRES Finance Plugin for Claude Code**

The TRES Finance Plugin is listed in the Claude plugin marketplace. It describes itself as the first official TRES Finance plugin for Claude Code, and it names three areas of work: blockchain accounting workflows, ledger management and transaction analysis.

**Connection.** The plugin connects to the hosted TRES Finance MCP (Model Context Protocol) server. The address given for that connection is ai.tres.finance.

**Data handling.** According to its marketplace listing, the plugin collects no usage telemetry. The listing points to the TRES Finance privacy policy at https://tres.finance/privacy-policy/.

**Skills.** Alongside the server connection, the plugin includes skills, each of which has a description of its job and of the requests it is meant for. Six skills are listed as included:

- tres-asc845-swap-reprice-skill
- tres-asset-balance-validation
- tres-cost-basis
- tres-data-collection-commit
- tres-erp-rule-suggestions
- tres-explorer-tx-to-ledger

All six names begin with the prefix `tres-`, and the rest of each name points to its subject: swap repricing under ASC 845, validation of asset balances, cost basis, data collection commits, ERP rule suggestions, and moving a transaction from a blockchain explorer into the ledger. The listing therefore presents two kinds of component, namely one connection to the hosted server at ai.tres.finance and six named skills for accounting work in TRES Finance.